Before a coding bootcamp recommends any tool to students, its instructor Owen checks two things: what else gets pulled in with it, and who will fix it if it breaks. He asked both questions about a plugin for stepping through Claude Code's file edits.

The plugin is Replay Theater, a Claude Code mod. It has no dependencies and no third-party notices, with both listed as "None". It does require a terminal and Claude Code 2.1.287 or later, where mods load by default.

On the second question, Replay Theater is shared as-is as part of claude-code-playground. It is not an official Anthropic product, and no support or maintenance is implied; the repository's root README and LICENSE are the places it points to. Owen can present it to students as an example of a mod that records tool calls without changing them.